**Q: If a channel's `updated_at` hasn't moved, can I safely assume that nothing about it changed in Claude Tag?**

No. In the Claude Tag API (beta, Claude Enterprise only), two changes can leave a Slack channel's `updated_at` where it was.

The first is Bundle attachment. Attaching a Claude Tag Bundle to a channel, or detaching one, doesn't move the timestamp by itself. To follow attachments, check where the Bundle is attached.

The second is reply mode. When a person changes the reply mode of a channel that is shared across workspaces of a Slack Enterprise Grid, `updated_at` might not move. A poller that watches only the timestamp can miss both kinds of change.